Only the first of the Skills Cookbook's three notebooks was listed as complete and tested, and its file downloads were noted as working. Work was to turn next to Financial Applications, the second notebook, with Custom Skills Development following it as the third. This order of priorities was recorded under "Project-Specific Notes" in skills/CLAUDE.md, the Claude Code guide in the claude-cookbooks repository.